**Worked example: screening Xero bills for duplicates**

Step 4 of the month-end-prep skill, part of Anthropic's Small Business plugin, looks for duplicates. On a Xero ledger it scans bills and invoices, because a bill entered twice sits as two unpaid documents and generates no bank line until one is paid. A scan of the bank side cannot see it.

The test uses a few document fields. `contact.name` is the supplier or customer, `total` is the document total, and `line_item_cardinality` is the number of lines, where a value above 1 means a split. `status` is one of `AUTHORISED` (approved, unpaid), `PAID`, `DRAFT` or `VOIDED`, and drafts are excluded from the close.

A pair is flagged only when all four conditions hold:

1. The `contact.name` is the same.
2. The `total` is the same, within 0.01 in the business currency.
3. The dates fall within 5 calendar days of each other.
4. Both are `AUTHORISED`, or one is unpaid and one is paid within the window.

Consider these illustrative cases.

*Case A.* Two bills from one supplier, each AUD 420.00, are dated three days apart, and both are `AUTHORISED`. All four conditions hold, so Claude presents the pair to the owner as a suspected duplicate.

*Case B.* Two such bills are dated twelve days apart. The date condition fails, so no flag is raised.

*Case C.* One bill has `line_item_cardinality` of 2, with two lines for identical amounts. This is one document, and two lines on one bill never form a duplicate pair. The QuickBooks rule "group by `TxnID` before comparing" translates in Xero to "compare documents, never lines".

*Case D.* One of two matching bills is a `DRAFT`. It is outside the close.

A flag is only a suspicion. Recurring weekly bills from the same supplier are the usual false positive.